**How to turn on and use cost-code tags for Claude chats, Claude Code sessions and Cowork tasks**

These steps cover the beta that Anthropic announced on December 11, 2026, which lets people label a chat, a Claude Code session or a Cowork task with a tag such as a cost code. The work is divided among an Owner, the users who apply tags, and the admins who review spend.

**Before starting**

Confirm that the organization qualifies. The beta is open to eligible organizations on Claude Enterprise.

**Step 1: An Owner enables tagging**

Chat and session tagging is off by default, so this step comes first.

1. Go to Organization settings > Organization > Tags.
2. Open a tag.
3. Set Chats and sessions to Optional.

**Step 2: A user applies a tag**

There are two ways to begin. The user can choose + > Tags in the message box, or type this command:

```
/tags
```

Either way, the user then picks a value for the tag.

**Step 3: An admin reviews the spend**

Admins open the Spend by tag page to find the results. It shows the spend for tagged chats, Claude Code sessions and Cowork tasks by tag.

**If tagging is still off**

Check the two conditions above: whether the organization is an eligible one on Claude Enterprise, and whether an Owner has set Chats and sessions to Optional on the tag.